**Q: Our integration runs with thinking turned off. What do we send to get the same behavior on Claude Sonnet 5.5?**

Switch the thinking type to `between_tools`. On the Claude API, that is how you run Claude Sonnet 5.5 without up-front thinking (the reasoning a model does before it begins its reply), and the model has no lower thinking setting:

```json
{"thinking": {"type": "between_tools"}}
```

Integrations that have thinking off today should move to this value. Check your effort level when you do. Effort is the main control for how much the model thinks, and Claude Sonnet 5.5 accepts `between_tools` only at `high` effort or below. `high` is the default on the Claude API.